**Confirming that your Claude Managed Agents server is ready before creating an agent**

Before you point a client at a freshly started self-hosted Claude Managed Agents server, look for `"status":"ready"`. The server's first checks take a few seconds, and during that window it may report `"status":"degraded"`, so try again shortly. Start troubleshooting when `degraded` doesn't clear or when the reply is `"status":"not_ready"`. For the Compose stack, the status comes from `curl -s http://127.0.0.1:8400/cma-server/readyz`.